**Switched someone to Custom and now she only sees settings**

*I'm new to admin work on our Claude Enterprise plan. I changed a colleague's role to Custom, assuming she'd keep basic access, but she signs in and lands on her settings page. Did I break her account?*

What she's seeing is expected when the Custom role has nothing behind it. Unlike User, Admin or Owner, the Custom role has no built-in permissions; access comes entirely from the custom roles assigned to a member's groups. If she isn't in any group, or none of her groups has a custom role assigned, she has no permissions, can't access any products, and lands on her settings page at sign-in.

Open Organization settings > Groups and check two things: that she belongs to a group, and that the group has a custom role assigned to it.